A booking service's developer has a tool that sometimes needs a confirmation before canceling a reservation, and sometimes needs a payment. Elicitation, a feature of the Model Context Protocol (MCP), lets his server pause mid-tool call to ask the user for input. Form mode sends a simple schema that the client renders as a native form, suited to requesting a missing parameter, confirming a destructive action or disambiguating options. That fits the cancellation. URL mode hands the user to a browser to complete downstream OAuth, take a payment or collect any credential that should never transit the MCP client. That fits the payment. Anthropic says both keep the user in the flow instead of sending them to a settings page. As of April 22, 2026, form mode was broadly supported, and URL mode was supported in Claude Code, with more clients in progress.